The investment-proposal skill, published by Anthropic in the anthropics/financial-services repository, follows a workflow of four steps. Step 1, Prospect Context, gathers information about the prospective client. Step 2, Proposal Structure, lays out the parts of the proposal. Step 3, Customization, adapts the proposal to that particular prospect. Step 4, Output, produces the finished deliverables. The skill belongs to the meeting-prep-agent plugin.